Searching `/memories/team.txt` for `Owner: Dana` can go wrong in three ways: the file may be absent, the text may not be there, or it may be there on several lines, say 4 and 9. No edit happens in any of them. Filled in for this example, the recommended replies from your application are listed below in that order. They belong to the `str_replace` command of the Claude API memory tool, whose search text is `old_str`.

```text
Error: The path /memories/team.txt does not exist. Please provide a valid path.
No replacement was performed, old_str `Owner: Dana` did not appear verbatim in /memories/team.txt.
No replacement was performed. Multiple occurrences of old_str `Owner: Dana` in lines: 4, 9. Please ensure it is unique
```